**`user.tool_confirmation` for a custom tool**

`user.tool_confirmation` approves or denies a Claude Managed Agents (beta) custom tool call whose `evaluated_permission` is `ask`. An approval is only the first of two events: after sending it, run the tool and send a `user.custom_tool_result`. After a denial, neither run the tool nor send a result, since the server answers the call. This Python snippet sends the approval, where `event` is the `agent.custom_tool_use` event:

```python
client.beta.sessions.events.send(
    session.id,
    events=[
        {
            "type": "user.tool_confirmation",
            "tool_use_id": event.id,
            "result": "allow",
        },
    ],
)
```